**Q: Building an MCP server with webhooks here. Do I really need a database for subscriptions, and what happens to clients if I restart without one?**

With short TTLs, memory is enough. Under the Model Context Protocol (MCP) Events extension (SEP-3415, created 2026-10-05, status Final), a server that grants short webhook lifetimes can keep all subscription state in memory: event name, arguments, callback URL, secret and derived `id`.

After a restart, clients resubscribe with `events/subscribe` on their next refresh cycle. For event types backed by a durable upstream, the client's persisted cursor (its saved position) recovers events that occurred during the gap. Emit-only event types lose those events.

This option covers short grants only. A server granting long or no-expiry TTLs MUST retain subscriptions across restarts.